**`keep-coding-instructions` and plugin-distributed output styles in Claude Code**

`keep-coding-instructions` is an option in the frontmatter of Claude Code output styles. It was added in version 2.0.37, released on November 11, 2025, one week after version 2.0.32 un-deprecated output styles. Another output style change followed in version 2.0.41 on November 14, 2025, when plugins gained support for sharing and installing output styles.